**Last quarter's `ca.crt` and `ca.key` for our Claude Enterprise MCP tunnel still exist. When is it OK to deploy with them again under "Your own CA"?**

Reuse is fine when the certificate authority (CA) meets these conditions:

* You created it for the **Your own CA** option.
* It's active on the tunnel.
* Setup hasn't refused it.

Several clusters sharing one CA is a typical case. When the conditions hold, use the existing `ca.crt` and `ca.key`, and skip two steps: creating a CA and adding it to the tunnel with an Owner.

The rest still applies. Set `caSecret: tunnel-ca` in the `certificates` block of the Helm chart's `values.yaml`, create the `tunnel-ca` Secret from the two files, and then delete your working copy of `ca.key`.